**Glean as a context platform for enterprise AI**

Glean is a partner product offered in the Claude Marketplace. Its listing there labels it a "context platform for enterprise AI" and marks it as powered by Claude. The listing sums up the product in one line: "Turn company context into answers and action with Glean Assistant and Glean Agents." Those two named products carry the two halves of the sentence, with Glean Assistant supplying answers and Glean Agents supplying action.

The word "context" has a specific meaning in Glean's description of itself. According to the listing, Glean connects four things across an organization's systems: company knowledge, people, decisions and workflows. The stated purpose of connecting them is to give two kinds of users, employees and AI agents, the context they need to get work done.

Glean Assistant is the part of the platform that employees use for questions. It runs with Claude models and brings together information from the systems that have been connected to Glean. The listing gives it two jobs: helping employees find answers, and helping them make informed decisions on the basis of company knowledge. The platform description and the Assistant fit together directly, since the knowledge that Glean connects across systems is the material that Glean Assistant gathers for an employee who has a question to answer or a decision to make.